The `Model` field of `anthropic.MessageNewParams` takes a plain model id in the Claude API Go SDK, because the type `anthropic.Model` is simply an alias for `string`. Selecting Claude Opus 5.6 looks like this:

```go
params := anthropic.MessageNewParams{
    Model:     "claude-opus-5-6",
    MaxTokens: 16000,
    Messages: []anthropic.MessageParam{
        anthropic.NewUserMessage(anthropic.NewTextBlock("Name three primary colors.")),
    },
}
```

String ids work for every model on every version of the SDK, so the installed release does not limit which id can be written there.